Whenever a page request came back unanswered, the author of a camera price-comparison bot downloaded the page with a hand-written HTTP routine, assuming the request had been dropped.

The routine is unnecessary. On the Claude API, an unanswered `server_tool_use` block is a pending call to a tool that Anthropic runs, and it appears in two cases. A long turn may stop with `pause_turn`, which the bot continues by re-sending the assistant content as-is. Or Claude may call a client tool alongside it and stop with `tool_use`, which the bot continues by adding a user message of `tool_result` blocks. In both cases the API runs the pending server tool at the start of the next request. That request must still define the waiting tool in `tools`, or the API returns an error.